"Base directory for this skill" is a value that the claude-api skill displays when it loads. It supplies the `<base directory>` part of `<base directory>/shared/evals/report`, the folder containing the skill's eval report builders. The report commands store that folder in a shell variable before choosing between `build-report.mjs` and `build-report-lite.mjs`:

```bash
R="<base directory>/shared/evals/report"
```

The placeholder is replaced with the displayed path before the command runs.